**Usage tracking in a Claude for Teachers organization**

Usage tracking is one of the standard Claude Enterprise admin controls included with a Claude for Teachers organization that a US K-12 school or district sets up. Admins track usage in Organization settings, the area that also holds the controls for members, roles, single sign-on (SSO), domains, and connectors. Staff in the organization get the same usage allowance as an individual Claude for Teachers account, at no cost.